Running a small print shop, an owner wants to hear about unusual overtime without being questioned over the press operator who always works a little extra.

Anthropic's Small Business plugin handles this in its payroll-prep skill by comparing each person with their own history. A flag fires when someone's overtime rises above 125% of their trailing 4-period average, meaning their average over the previous four pay periods. It also fires on any overtime for someone who normally has none. A separate check flags total hours more than 10% above the schedule, but only when a schedule exists.

The skill's example shows the tone: "Dee logged 14.5 OT hours. Her four-period average is 2. That is 12.5 hours above normal, about USD 560 extra. Real, or a punch problem?" The operator whose overtime stays near his average does not trigger the pattern check.